**How long `effort` frontmatter lasts**

The `effort` frontmatter field, which overrides Claude Code's effort level, has a different duration for skills and subagents. In a skill, it applies until the end of the turn the skill runs in. If the skill sets `context: fork`, it applies for the forked subagent's run:

```markdown
---
effort: xhigh
context: fork
---
```

In a subagent, it applies while that subagent runs, unless the invocation overrides it.